**Sharing a key between two organizations**

Two brands, a furniture shop and a lighting shop, belong to one e-commerce company, and each has its own Anthropic organization on Claude Platform. The developer who set up an encryption key for the furniture organization wants the lighting organization to use the same key. So far the key carries only the first organization's ID.

Under customer-managed encryption keys (CMEK), a key in your key management service (KMS) wraps Anthropic's data keys, and the Anthropic organization ID on the key ties it to an organization. On Claude Platform and Claude Enterprise, a key shared between organizations carries each organization's ID.

He therefore adds the lighting organization's ID alongside the existing one. Depending on the KMS, IDs go in a key policy condition, a label, or a tag. A key lacking the ID fails the check at **Verify** (**Add** on Claude Enterprise).